The working directory boundary is a Claude Code protection that applies in Manual mode, the permission mode that starts read-only. Claude Code asks before its file tools read or write outside the folder where it was started and that folder's subfolders. Some of its own files, such as auto memory files, are read and written without asking. Adding a folder as an additional directory lets Claude Code read it without the prompt. The boundary is only a permission prompt, so an approved Bash command can still write anywhere the user account can, unless sandboxing restricts it.